The server `name` in an `mcp_servers` definition, used by the Claude API's MCP connector (beta) to identify a remote MCP server, should be short and built only from ASCII letters, digits, hyphens and underscores. Names that break this rule can return a 400 on Claude Opus 5.6 and Claude Sonnet 5.6. The same string is repeated as `mcp_server_name` in the matching `mcp_toolset` entry of `tools`.

```json
{"type": "url", "url": "https://example/sse", "name": "example-mcp"}
```